To find out where a Foundry backend sends its requests after moving Java code to Claude API version `2026-10-21`, you need the method that returns the destination URL. The value ends in `/anthropic` and comes from the base URL you set or, alternatively, is built from the resource. In the Claude Java SDK that method is `baseUrl()` on `FoundryBackend`. Calls to the old `getBaseUrl()` have to be changed, since it has been removed.

```java
// backend is a FoundryBackend
// Removed: backend.getBaseUrl();
backend.baseUrl();
```